**A big client has two Claude organizations. Can I attach both to the single profile I keep for them?** I figured a profile was just a customer account that could hold several payers.

**Answer:** No. In Linked billing (beta on the Claude API), a user profile, meaning the record in your organization that stands for a customer, can link to only one Claude organization within your app. The limit also runs the other way: within one app, a customer's organization can link to only one of your profiles.

For this client, keep two profiles, one for each organization. Because the pairing is strictly one-to-one inside an app, decide which profile represents which organization before you link your first customer rather than partway through onboarding.